A document-collection workflow sold to corporate legal teams begins with a roster of employee emails kept in the product's own matter records. Its developer now has to add Claude Enterprise chats and projects, and needs a path from those emails to the right content.

The typical eDiscovery flow on the Compliance API has three steps:

1. List the users of one or more organizations with `GET /v1/compliance/organizations/{org_uuid}/users`, using a Compliance Access Key with `read:compliance_user_data`.
2. Filter that list against your own external records, for example by comparing `email` with the roster.
3. Feed the surviving `user_...` IDs into chat and project queries. Chats and messages accept them in `user_ids[]`.

Step one returns active members only. Removed users disappear from it immediately, though their historical activity stays queryable in the Activity Feed by the same ID for the full retention window.